**I've used AI tools that state holdings confidently and get them wrong. If I give the claude-for-legal case-brief skill only a case name, I take it the shaky parts get marked somehow?**

They are supposed to be. The `/case-brief` skill in the law-student plugin of Anthropic's claude-for-legal repository forbids Claude from briefing from memory without flagging. When you supply only a case name, without the case text, and Claude works from what it thinks it knows, every line it is unsure about gets an `[UNCERTAIN]` or `[VERIFY]` tag. The skill also carries a warning for you: "Don't put a brief in your outline unless you've confirmed it against the actual case." Pasting the case text lets Claude extract the court's own language.